**Binti and Claude in stages**

Anthropic's case study on Binti, a technology company for child welfare agencies, covers the company's record, its choice of Claude, the response and its plans.

**Binti's overall record.** The company helped agencies approve over 100,000 foster and adoptive families in total. Annual approvals rose by about 30%, the days needed to approve families fell by about 18%, and time spent on administrative work dropped by 20-40%.

**Choosing a model.** Binti required HIPAA compliance, SOC 2 certification and guarantees against training on client data. It evaluated multiple AI models using mock family interviews and chose Claude for excelling at both security and appropriate boundaries. Co-founder and CEO Felicia Curcuru said that Anthropic does not train on Binti's data and "made HIPAA compliance straightforward."

**Adoption.** Curcuru said that uptake is quick once agency leaders, who are focused on reducing burnout and retaining skilled social workers, see the time saved. Families, she said, are often very open to AI handling paperwork, since they want the worker's full attention and fewer delays. Supervisors called AI-assisted reports "consistently more thorough and accurate than what we typically see."

**Headline licensing result.** The case study headlines a 20% reduction in family licensing timelines, from 110 days to under 90 days.

**Next steps.** At the time of the case study, Binti planned to extend Claude across the entire child welfare continuum while remaining committed to human-led AI. Identifying kin who can support a child and helping families access critical resources were among the future applications, always with human judgment at the center.